**`enrollment_method` and `platform` on `trusted_device_enrolled`**

`enrollment_method` and `platform` are two fields of the `trusted_device_enrolled` activity in the Claude Compliance API feed (`GET /v1/compliance/activities`), which records a device being enrolled as trusted for a user's account. `enrollment_method` states how the user confirmed their identity while enrolling the device and takes `"oauth"`, `"session"` or `"unspecified"`. `platform` states the kind of client the enrollment request came from. Its seven values are `"android"`, `"claude_in_slack"`, `"desktop_app"`, `"ios"`, `"unspecified"`, `"web_claude_ai"` and `"web_console"`.